**`repo_ids_removed` when names are withheld**

`repo_ids_removed`, in a `github_access_changes` item of the Activity Feed event `ccr_agent_proxy_profile_updated`, gives the GitHub IDs of repositories that lost write access on a Claude Tag Bundle. Sometimes an ID is all you get, because removed repositories appear only by ID in two cases:

* The change used the API, and your organization stores data outside the US.
* Your organization uses a customer-managed encryption key, might use one, or couldn't be checked for one.

The Claude Tag API is in beta for Claude Enterprise organizations only.